A property management assistant on `claude-sonnet-5-6` began with 20 functions for leases and repair tickets. After parking, utilities and inspections were added, the count reached 85, and the assistant now sometimes calls the wrong one. The developer is thinking of splitting it into several smaller bots.

The symptom matches a known threshold: Claude's ability to pick the right tool degrades once more than 30–50 tools are available. Claude Platform's tool search tool, offered on Claude 4.5 and later models, avoids presenting the whole set at once. Claude searches the catalog and loads a focused group of relevant tools on demand, so selection accuracy stays high even across thousands of tools.

The developer keeps a single assistant, adds `{"type": "tool_search_tool_bm25_20251119", "name": "tool_search_tool_bm25"}` to the `tools` array, and marks most functions `defer_loading: true`, which holds them back until a search finds them. The search tool must not be deferred.